**An unattended pipeline**

Greg runs the build pipeline for a mapping company and wants a nightly job in which Claude Code works through the repository. Nobody is awake to complete an interactive login, so he has been thinking about copying his own AWS credentials onto the runner.

A role is the intended approach. For CI and automation with Claude Code on Claude Platform on AWS, the Anthropic-operated Claude API with AWS authentication and IAM access control, Greg gives the runner an IAM role with permission to invoke the Anthropic service and sets `AWS_REGION`. Claude Code signs requests with SigV4 using the standard AWS credential chain, and the chain picks the role up automatically.

The job's environment needs the routing variables, with Greg's own workspace ID in place of the example:

```bash
export CLAUDE_CODE_USE_ANTHROPIC_AWS=1
export ANTHROPIC_AWS_WORKSPACE_ID=wrkspc_01ABCDEFGHIJKLMN
export AWS_REGION=us-east-1
```